Laboratory instrument data can be represented with semantic consistency by writing it in a JSON-based standard called the Allotrope Simple Model (ASM). A description of this standard is found in `bio-research/skills/instrument-data-to-allotrope/references/asm_schema_overview.md`, the schema overview that accompanies the instrument-data-to-allotrope skill. The skill ships in the bio-research plugin, which lives in the GitHub repository anthropics/knowledge-work-plugins.